**I'm writing PHP against `$client->beta->skills` on SDK 0.45.0 and can't find `BetaSkillVersion`, which a Python teammate uses. Am I missing something?**

PHP names two of the types differently. On SDK releases where the beta Skills namespace no longer sends the `skills-2025-10-02` header (PHP SDK 0.45.0 and Python SDK 1.2.0 onward, for example), Claude Skills API responses from that namespace use beta type names:

| Most SDKs | PHP |
| --- | --- |
| `BetaSkill` | `BetaSkill` |
| `BetaSkillVersion` | `SkillVersion` |
| `BetaDeletedSkill` | `BetaDeletedSkill` |
| `BetaDeletedSkillVersion` | `DeletedSkillVersion` |

So the type you want is `SkillVersion`. The `Beta` prefix doesn't mean the old beta response format: these types carry the same shapes that `$client->skills` (Python: `client.skills`) returns. Earlier SDK releases are typed to the old beta shapes.